Industry benchmarks found on the internet know nothing about a particular owner's market. For that reason, an ad campaign's status is better measured against the same account's trailing 90-day average, meaning its own average over the preceding 90 days. This is the baseline chosen by the ad-manager skill in Anthropic's Small Business plugin, whose diagnostics reference expresses its cutoffs for the statuses Working, Watch and Problem relative to that average.